A Model Context Protocol (MCP) server that supports the Tasks extension says so in its capabilities. Under protocol version 2026-07-28, `ServerCapabilities` has an `extensions` map whose keys identify optional extensions and whose values hold per-extension settings. For Tasks with no settings, the server sets the value to `{}` under the prefixed key `io.modelcontextprotocol/tasks`:

```json
{ "extensions": { "io.modelcontextprotocol/tasks": {} } }
```